**Q: We route Claude Code through our own gateway with `ANTHROPIC_BASE_URL`. What context window do we get? Our gateway only handles 200K.**

Claude Code 2.1.285, released on September 29, 2026, changed sessions behind a custom `ANTHROPIC_BASE_URL` to use the 1M context window of models that have one. Those models are Opus 4.7+, Sonnet 5+ and Fable.

Your gateway is the case that needs an extra step. If a gateway stops at 200K, run this command in Claude Code:

```
/autocompact 200k
```

So with Opus 4.7 or later, Sonnet 5 or later, or Fable, a custom base URL means a 1M window, and `/autocompact 200k` is the adjustment for gateways limited to 200K.